**Q: Our collector doesn't accept traces at `/v1/traces`. How do I point an Anthropic telemetry destination at a different path with Terraform?**

Set `traces.endpoint_url` on the `anthropic_telemetry_destination` resource of the Anthropic Terraform provider. It takes the full URL of your traces endpoint, and the API posts to it exactly as given, appending nothing.

The rules for the destination's own `endpoint_url` also apply here (`https`, a hostname instead of an IP address, port 443 if a port is given, and no query string, fragment, or username and password), except that any path is allowed. Its scheme, host and port must match the destination's `endpoint_url`, and the limit is 2,048 characters.

```terraform
resource "anthropic_telemetry_destination" "example_telemetry_destination" {
  endpoint_url = "https://gateway.example.com"
  workspaces   = { all = {} }
  traces       = { endpoint_url = "https://gateway.example.com/ingest/spans" }
}
```